**Q: I pay for Claude Max and mostly use it through Claude Code for programming. Since that's a developer tool, I figured the commercial data deletion rules for Team and Enterprise apply to me. Correct?**

Using Claude Code doesn't move your account into the commercial category. Anthropic treats Claude Free, Pro, Max and Ultra as consumer products, and that classification holds when an account on one of those plans uses Claude Code. Your Max account therefore falls under the Anthropic Privacy Center's separate guidance for consumer products. The article about deleting data sent via Team and Enterprise plans concerns commercial products, such as Claude for Work and the Anthropic API, so don't rely on it for your situation. Consult the consumer guidance instead.